An advisor who just moved firms hasn't linked his estate planning software yet, but he has an attorney's letter and last year's return for a household somewhere in his email.

The estate-and-tax-brief skill in Anthropic's Claude for Financial Advisors plugin plans for this. If the estate-plan read or the tax look-back read returns `NOT CONNECTED`, Claude says that the source isn't connected in this session and offers a fallback. The advisor can connect it, or paste or upload material: a trust/estate summary (such as a trust schedule of assets, an attorney letter or his own notes), or a prior-year return or tax summary. Claude doesn't wait. It writes the brief with the section marked "— pending estate documents" or "— pending tax documents" rather than guessing at the plan or estimating the taxes, and folds in whatever he provides afterwards.